Some actions should happen automatically whenever Claude Code reaches a certain moment, for instance formatting a file each time Claude edits it. The action might be running a shell command, sending an HTTP request, calling an MCP tool, prompting a model, or starting a subagent. In all five cases, the Claude Code feature that ties the action to a point in the lifecycle is called a hook.